Lovable is an app building platform that appears in the Claude Marketplace, in a listing labeled "App building platform | Powered by Claude". The listing's one-line description reads: "Lovable empowers anyone to build, manage, and run apps or websites." That description names three stages, namely building an app or website, managing it and running it, and it addresses the platform to anyone who wants to make one.